**Q: Once the research is done, what does the Common Room call-prep skill turn it into?**

The call-prep skill in the Common Room plugin synthesizes four things from its account and contact research. First is the call objective: discovery, demo, expansion, renewal or QBR (quarterly business review). Second is a set of 3–5 talking points, each grounded in a specific signal. When company context is available, meaning what the user's company sells and who it sells to, those talking points are also tied to the user's product. Third come 2–3 likely objections or topics that the customer may raise. The last item is a recommended outcome for the call.